To keep measurements accurate and to lighten the load of reporting by hand, an organization evaluating an AI pilot should gather its data automatically wherever it can. Doing so makes the pilot's impact and adoption easier to measure. The task is also one that AI is well suited to, according to Anthropic, which makes the recommendation under the heading "Establish measurement discipline" in its Enterprise AI Transformation Guide.